To check code quality before a task is completed, a Claude Code plugin can attach a shell script to the `Stop` hook. The example plugin `code-quality` does this with a `command`-type hook declared in its `hooks/hooks.json`, which runs:

```bash
bash ${CLAUDE_PLUGIN_ROOT}/hooks/scripts/validate-commit.sh
```

Here `${CLAUDE_PLUGIN_ROOT}` keeps the path reference portable. The bash script it points to is `validate-commit.sh`, stored in the plugin's `hooks/scripts/` directory. Both files appear in the standard plugin example of the plugin-structure skill, part of Anthropic's plugin-dev plugin in the anthropics/claude-plugins-official repository on GitHub.